An Enterprise Admin API key is the credential that a Claude Enterprise organization uses with the beta IP allowlist endpoints of the Admin API. The primary owner creates it in claude.ai, inside the organization whose allowlist needs managing. The place of creation matters, since the key reaches that organization's list and no other organization's.